**Q: What is the brand-style skill in Anthropic's Small Business plugin actually for?**

It is the one place where a business owner controls how the plugin's output looks and how it is delivered. The skill, found in the GitHub repository anthropics/knowledge-work-plugins, sets and updates the owner's brand look and output preferences. Every page and document the Small Business plugin produces then follows those settings automatically. On first setup, brand-style runs inside `smb-onboard`, the plugin's onboarding skill. After that it works as a standalone skill, so an owner can change the look or the delivery format at any time with one sentence.